**What counts as a check for Claude Code**

A check that Claude Code uses to confirm its work can be almost anything, on one condition: Claude must be able to read the result. A test file qualifies, as does a build's exit code, a linter, a script that diffs output against a fixture, or a browser screenshot placed next to the mockup. When the repository already has one of these, the command that runs it is the single most useful line to put in `CLAUDE.md`, the file loaded into every session.